A computer science student is building a study-group video app for a course project. The video layer never starts up, and the screen tells him nothing about the cause.

His app uses the Zoom Video SDK in Flutter, and the Zoom plugin for Claude, in Anthropic's knowledge-work-plugins repository, addresses this under SDK initialization failures in its Flutter troubleshooting guide. One check concerns configuration. `InitConfig`, the initialization settings, should contain this value:

```
domain: "zoom.us"
```

Another step makes the failure visible. The guide says to catch `PlatformException` from `initSdk`, the call that initializes the SDK, and to log three of its fields: `code`, `message` and `details`. With all three in the log, the student has an actual error to read when initialization fails again.